**`permissions.blockReadsOutsideWorkingDirectories`**

`permissions.blockReadsOutsideWorkingDirectories`, the read block, is one setting the Claude Code engine names on a permission ask. It accounts for two asks: one about a shell command that reads outside the working directories, and, while the block is on, one about a command the model wants run outside the sandbox, which is what holds its reads in. The file tools do not ask; they refuse such a read outright. Under the sec-default mod, that deny holds as it is.